**Q: I thought data residency on Claude Platform was one region setting. Why am I seeing two "geo" terms?**

Because data residency has two separate controls, each answering a different question. Inference geo governs where model inference runs, that is, the place where the model processes your requests. Workspace geo governs where data is stored at rest. So a question of the form "where does the computation happen?" points to inference geo, and "where is the stored data kept?" points to workspace geo. When you describe your setup to a colleague, name the control you mean, since "region" alone leaves it unclear whether you are talking about processing or storage.